"Still waiting" in the event history of a Claude Managed Agents session (beta) doesn't prove that a custom tool call never ran. A call that the client executed, but whose result failed to reach the session, looks exactly the same. This matters on reconnect, when a C# client reads `(await client.Beta.Sessions.Events.List(session.ID)).Paginate()` and answers what appears unanswered. The rule is that no call is ever started twice, so the client needs its own record of the `ID` of every `BetaManagedAgentsAgentCustomToolUseEvent` that it has begun to run.